Claude Whiteboards is on by default on Team plans, according to the Claude changelog entry in which Anthropic announced the feature's general availability. Whiteboards is the Claude feature where a team brainstorms with Claude on one shared board, and Team is one of the plans that the announcement listed for its rollout.